**Can I find out which Workspaces have a certain user profile attached? I assume paging works in both directions like it normally does.**

You can filter that way, but paging is forward only. The Claude API's List Workspaces endpoint, `GET /v1/organizations/workspaces`, has an optional `user_profile_ids[]` query parameter. Give it user profile IDs, which look like `uprof_...`, and it returns only the Workspaces that have one of those profiles attached. A request can carry at most 10 of these IDs.

With this filter, the `before_id` cursor, which normally returns the page before a given object, isn't accepted. Move through the results with `after_id` instead: take `last_id` from each response, send it as `after_id` in the next request, and continue while `has_more` is true.